Domain verification is a prerequisite for single sign-on (SSO) to Claude with Microsoft Entra ID as the identity provider. The organization verifies its domain in Claude's Identity and access settings, and this has to be done before the Entra configuration begins. The requirement holds for Team plans, Enterprise plans, and Console organizations. The Claude Help Center article "Set up single sign-on" covers the full setup path, including domain verification.